**Q: How do I get Claude to nudge me every weekday to do my AI Fluency for Scientists lesson?**

Ask for a scheduled task. Open claude.ai, start a new chat and paste the sample prompt from Claude Academy's AI Fluency for Scientists (beta) course, replacing the bracketed part with your time:

```
Set up a scheduled task that runs every weekday at [a time of day] for the next eight weeks.

Each time, remind me to do the next module of my course, AI Fluency for Scientists. Give me one short line of encouragement and this link: academy.claude.com/courses/ai-fluency-for-scientists

Send it by email if you can. If you can't, tell me where I will see it.
```

The prompt states the schedule, then the reminder's contents, then the delivery preference. It doesn't assume email is possible: the last line asks Claude to say where the reminder will appear otherwise.